**Q: Who built the Feature Factory at Twilio, and how long did it take?**

Michael Carpenter built it. He is Director of Product on Twilio's Programmable Voice team, and at the time of Anthropic's customer Q&A he had spent 11 years at the company helping developers build on its communications APIs. According to that Q&A, he built the Feature Factory, a self-learning development system, over 51 days, working solo with Claude Code.

His employer, Twilio, provides programmable tools and APIs that let developers and businesses integrate voice, video, text messaging, email and authentication capabilities directly into their own applications.